One subagent in a multiagent Claude Managed Agents session has gone off course, while the other threads are doing useful work. Sending the plain interrupt below with the TypeScript SDK would halt too much, because it stops all threads that are not archived, the primary thread among them:

```ts
await client.beta.sessions.events.send(sessionId, {
  events: [{ type: 'user.interrupt' }],
});
```

The same plain form is also wrong for stopping only the primary thread. Targeting exactly one thread requires naming it, and the field for that is `session_thread_id`.